OCSF 1.6.0 is the version of the Open Cybersecurity Schema Framework that the mapping for Anthropic Compliance API Security posture activities targets. A pipeline that validates against a different version has to check the mapped attributes against that version. Two differences show why. In OCSF 1.7.0, `metadata.uid` identifies the OCSF event itself, while `metadata.original_event_uid` holds the identifier from the originating system. OCSF 1.9.0 deprecates `actor.app_name` in favor of `actor.application`.